`/merger-model [deal]` generates an accretion/dilution analysis for a mergers and acquisitions (M&A) deal in Anthropic's Investment Banking Plugin, found in the anthropics/financial-services repository. The deal is described in the argument:

```
/merger-model Acquirer acquiring Target
```

Besides the accretion/dilution analysis, the output includes sources and uses, pro forma financials, and sensitivity on purchase price and synergies.